**`/status` and where fast mode spend is reported**

`/status` in Claude Code shows how the user signed in, and the sign-in method decides where spending on fast mode (the faster, higher-priced configuration) can be seen.

```
/status
```

A `Login method` row, with a value like `Claude Max account`, indicates a Claude subscription. An `API key` row in its place indicates that requests are billed to a Claude Console organization.